The agent build order in `prompts/BUILD_PLAN_TEMPLATE.md`, from the archived anthropics/riv2025-long-horizon-coding-agent-demo repository, describes how the demo's coding agent builds an application in phases. CDK is the infrastructure tool the demo's pipeline supports, and CI/CD is the automated deployment pipeline.

```
Phase 1: Shared types + Frontend scaffold (React + Vite + Tailwind)
Phase 2a: CDK infrastructure + stub Lambda handlers → commit & push
Phase 2b: Wait for CI/CD deployment, then implement full handlers
Phase 3: Wire VITE_API_URL into frontend, connect to live API
Phase 4: Polish UI, write tests, final commit
```

The template adds: "Your implementation notes should align with this phased approach."